`onActiveSpeaker`, `onNetworkQualityChange`, `onAudioQos` and `onVideoQos` make up the audio/video events of the Zoom Meeting SDK Web Client View, per the Zoom plugin's `zoom-meeting-sdk-web-client-view` skill. `onActiveSpeaker` delivers an array of `{userId, userName}`. `onNetworkQualityChange` delivers `{level, userId, type: 'uplink'}`, with `level` running from 0 to 5: 0–1 is bad, 2 is normal and 3–5 is good.

```javascript
ZoomMtg.inMeetingServiceListener('onNetworkQualityChange', (data) => {
  // {level: 0-5, userId, type: 'uplink'}
  // 0-1=bad, 2=normal, 3-5=good
  console.log('Network quality:', data);
});
```